**`maxTurns` / `max_turns`, output styles and slash commands: who owns them now**

`maxTurns` in TypeScript, or `max_turns` in Python, is a Claude Agent SDK option whose job passes to your code on Claude Managed Agents (beta): the client counts turns itself. Output styles and slash commands move the same way. Your client applies them either before it sends a `user.message` event or after it receives an `agent.message` event. These shifts are the tradeoff for having Anthropic operate the agent loop.